**Is there a way to check only whether a plugin was shared org-wide, without wading through all the individual shares?**

Yes. Add the optional `target_type` query parameter to List Plugin Shares in the Claude Plugins API, which Claude Enterprise organizations can use. It narrows the results to shares with one kind of target:

- `organization` returns shares given to every member.
- `rbac_group` returns shares given to one RBAC Group.
- `organization_member` returns shares given to one member.

For your case, pass `organization`:

```bash
curl "https://api.anthropic.com/v1/organizations/plugins/$PLUGIN_ID/shares?target_type=organization" \
    -H 'anthropic-version: 2026-10-21' \
    -H "Authorization: Bearer $ANTHROPIC_API_KEY"
```